An analyst at a consulting firm is sorting AI customer stories into a spreadsheet with columns for industry, company size, product and region. He reaches the story about the maker of TurboTax and needs the right value for each column.

Anthropic's case study on Intuit supplies all four. The industry is financial services. The company size is listed as large. The product is the Claude Platform, and the location is North America.

For the summary column, the same case study gives two headline results. Millions of TurboTax customers were served during peak season, and helpfulness ratings were higher than for experiences not powered by Claude. His row for Intuit therefore reads: financial services, large, Claude Platform, North America.